**Undoing a change that is a value, such as an effort level**

A result of an eval-based latency search on the Claude API may differ from the current setup in its effort level, and the team wants to know what that difference bought. The test reruns the result with effort returned to whatever the baseline uses and everything else left in place. A different model, a different thinking setting or fast mode is handled identically, each set back on its own. Caching is taken out once as well. All of these count as kept changes under the removal check of a measured latency search.